Two sessions from the same agent in Claude Managed Agents can run at different effort levels even though nobody asked for a change. If one of them was created with a per-session model override, it uses that model's default level, since the agent's setting was discarded along with the rest of the replaced `model` object. Keeping a comparison between models at a chosen level means stating the level again, and a level that the overriding model doesn't support is rejected with a 400 error. The place to state it is `effort`, inside the `model` object of `agent_with_overrides`.